**A working curl command for downloading an Artifact**

*Question:* I've got a Compliance API key and an Artifact ID, and I'd love to try this from my terminal before writing any real code. Could someone show me the simplest call?

*Answer:* Put the ID in `ARTIFACT_ID` and the key in `ANTHROPIC_COMPLIANCE_API_KEY`, then call the Download Code Artifact Content endpoint:

```bash
curl https://api.anthropic.com/v1/compliance/apps/code/artifacts/$ARTIFACT_ID/content \
    -H 'anthropic-version: 2026-10-21' \
    -H "Authorization: Bearer $ANTHROPIC_COMPLIANCE_API_KEY"
```

The key travels as a Bearer token in the `Authorization` header, and `anthropic-version` is set to `2026-10-21`. The content streams back in chunks with no `Content-Length`. If the Artifact is a Claude Doc or a Claude Sheet, this exact command fails with a `422`, because those two types need the query parameter `multi_file_format=zip` on the URL.